The back office of a PHP web shop has an assistant that re-imports the supplier catalog, which takes minutes. The owner wants to keep asking about orders while the import runs. Async tools on the Claude Messages API allow it: the shop answers the import call at once with a running `tool_result`, then sends the outcome when the import ends.

The PHP SDK setup uses a client with 10 retries and the wait tool, which Claude calls when it has nothing to do or say until a result arrives:

```php
use Anthropic\Messages\WaitTool20261101;
use Anthropic\Messages\ToolResultBlockParam\Status;

$client = new Client(requestOptions: ['maxRetries' => 10]);
$wait = WaitTool20261101::with(maxWaitSeconds: 600);
```

`$wait` belongs in `tools`, beside the unchanged import tool. To mark the first result, pass `status: Status::RUNNING` in `ToolResultBlockParam::with(...)`. The raised retry count helps the loop get through a short API overload during the import.